**Q: The Contact Center note read scope ends in `:admin`, so the one for updating a note must be `contact_center_note:write:admin`, correct?**

No, that name does not match. The classic OAuth scopes reference in the Zoom plugin for Claude lists the update scope as `contact_center_note:write`, with no `:admin` suffix. Its description is "Manage all contact center note information", and its one associated API is Update a note.

Reading Zoom Contact Center notes does use the suffix. `contact_center_note:read:admin`, described as "View all contact center note information", covers List notes, Get a note and List engagement notes.